A fresh copy of the batching nudge, the sentence asking Claude Fable 5.1 to request independent tool calls in one response, is appended each time an agent loop sends tool results back. Every copy is a turn-scoped system message: `role: "system"` with `clear_at: "next_user_message"`, in beta under the header `mid-conversation-system-clear-at-2026-08-21`. Repetition does not pile up in what the model reads. The Claude API clears an earlier copy once a later user message exists, so the newest copy is the only one the model sees.